**Q: I'm building a local MCP server for Claude Code and my relative paths feel fragile, since they hinge on whichever directory the process starts in. Is there something steadier?**

Yes. When Claude Code spawns a stdio MCP server (one that runs as a local process), it sets `CLAUDE_PROJECT_DIR` in that server's environment. Read the variable inside your server process and resolve paths from it, with no dependence on the working directory.

Node:

```js
process.env.CLAUDE_PROJECT_DIR
```

Python:

```python
os.environ["CLAUDE_PROJECT_DIR"]
```

The variable exists in the server's environment, not in Claude Code's own. Referencing it in the `command` or `args` of a `.mcp.json` or `~/.claude.json` entry therefore needs a default, such as `${CLAUDE_PROJECT_DIR:-.}`.